**`content` on a retrieved memory version (`Content` in C# and Go)**

`content` is the field that retrieving a single memory version adds to the fields found in the version list response. It carries the complete text of that snapshot from a Claude Managed Agents memory store (beta), and the C# and Go SDKs spell it `Content`. Get a version ID from the list, then pass it to the retrieve call, shown here in Python:

```python
version = client.beta.memory_stores.memory_versions.retrieve(
    version_id,
    memory_store_id=store.id,
)
print(version.content)
```